Does a failed HTTPS request sent directly to the proxy mean that an MCP tunnel on Claude Platform (research preview) is broken? It does not, when the request is `curl https://<proxy>:8080`. The proxy listens for plaintext WebSocket and carries TLS within that stream, so curl reports `wrong version number` as the expected result. A Managed Agent or the Messages API is the way to confirm that the tunnel works.